**I'm writing one wrapper module for all the tools that Anthropic executes. Which concerns are shared, so I can put them in a base layer?**

Server-executed tools on the Claude API have five mechanics in common:

- The `server_tool_use` block, which records the call in Claude's response under an `id` prefixed `srvtoolu_`.
- `pause_turn` continuation, for when the API pauses its server-side loop on a long-running turn.
- Turns that mix server and client tools, where the server call waits until you return results for the tools your code runs.
- Zero Data Retention (ZDR) eligibility.
- Domain filtering.

Details that belong to an individual tool, such as the name of its result block (`web_search_tool_result` for web search), fit better in tool-specific code.